**Q: Our MCP tool already returned a task, and now it needs more input. Can I drop the state and have the client resend `tools/call` with the answers, as in the stateless flow?**

You can't. Model Context Protocol SEP-2322 (Multi Round-Trip Requests, Final, created 2026-02-03) allows a move from the ephemeral (stateless) workflow to the persistent (Tasks-based) one, but offers no way back. By returning a task, the tool has committed to storing server-side state for the task's duration, and all later interactions must use the Tasks API.

To get more input, set the task status to `input_required`, return `inputRequests` from `tasks/result`, and receive the answers through `tasks/input_response`. The SEP does not reflect changes made after finalization, so verify against the current MCP specification.